A blank entry puzzles Owen, who maintains a research assistant for a market-analysis team. One tab in a report of open tabs has no title and no address, and his validation code flags it as an error.

The entry is legitimate. In the beta Messages API on the Claude platform, a `BetaBrowserStateTabEntry` is one open tab reported in the `tabs` inventory of a `browser_state` block. Its `tab_id` is the identifier that the caller assigned to the tab. Its `title` and `url` describe the page the tab is currently showing and may be empty strings, and a blank tab has both empty.

The `active` marker shows which tab is active after the call. Whenever `tabs` is non-empty, exactly one entry is marked. Owen should let empty `title` and `url` values pass, and a more useful check is that a non-empty `tabs` list has exactly one active entry.